**Cluster nodes here may only pull from our in-house registry. Is that workable for installing the Claude Enterprise MCP tunnel stack with Helm?**

Yes. During an install or upgrade, Helm, the cluster nodes, and Docker need outbound 443 TCP to either `us-docker.pkg.dev` or your own registry mirror. Pointing them at the mirror satisfies that requirement, and the connection is used for installs and upgrades, not at runtime.

One step is separate from this. Verification with cosign, which happens before an install or upgrade, has its own destinations: `us-docker.pkg.dev` and `tuf-repo-cdn.sigstore.dev`, both on 443 TCP. The mirror alternative is given for Helm, cluster nodes, and Docker, so make sure that the machine running cosign can reach those two hosts.